A newsroom keeps its photo archive on an in-house server and wants a permanent process there that carries out an agent's file and shell commands whenever a session needs them.

That process is an always-on worker for a Claude Managed Agents self-hosted environment. In Python it reads the environment key and ID from two variables, authenticates `AsyncAnthropic` through `auth_token`, and runs `worker.run()` as an asyncio task:

```python
import asyncio
import os
from anthropic import AsyncAnthropic
from anthropic.lib.environments import EnvironmentWorker


async def main() -> None:
    environment_key = os.environ["ANTHROPIC_ENVIRONMENT_KEY"]
    environment_id = os.environ["ANTHROPIC_ENVIRONMENT_ID"]
    async with AsyncAnthropic(auth_token=environment_key) as client:
        worker = EnvironmentWorker(
            client,
            environment_id=environment_id,
            environment_key=environment_key,
            workdir="/workspace",
        )
        task = asyncio.create_task(worker.run())
        await task


asyncio.run(main())
```

The key appears twice, once for the client and once for the worker. Holding on to `task` gives the developer something to cancel at shutdown, which lets the worker upload changed memory files before it exits.